**OpenID Connect Discovery 1.0 in MCP authorization**

OpenID Connect Discovery 1.0 appears among the standards that Model Context Protocol (MCP) authorization builds on, where it is the alternative to RFC 8414 (Authorization Server Metadata). Both concern the step of MCP's OAuth 2.1 flow in which the MCP client fetches metadata from the authorization server and receives its endpoints and capabilities. The authorization server is the party that authenticates the user and issues access tokens for the MCP server. This flow covers HTTP-based transports rather than stdio servers.